**Q: I've got the model improvement setting turned off on my Pro account. If I rate a Claude Code session and then agree to share the transcript, have I just opted myself back into training?**

You haven't. Responses to Claude Code's session quality survey, the "How is Claude doing this session?" prompt, do not impact your data training preferences. They also cannot be used to train Anthropic's AI models. Both points extend to session transcripts submitted after the rating prompt, when you answer Yes to "Can Anthropic look at your session transcript to help us improve Claude Code?"

Sharing still has effects worth knowing. An uploaded transcript is retained for up to 6 months, and source code and file contents in it are sent as-is, with known API key and token patterns redacted.